**Wrong token in the vault means `sessions.create` throws and I retry, right? That's how my error handling is written.**

That handler won't fire for a bad token. In Claude Managed Agents (beta), a Model Context Protocol (MCP) server that rejects the credential, or that can't be reached at all, doesn't stop the session. It starts normally and you can keep interacting with it. The failure is reported through a `session.error` event that includes `mcp_server_name`, identifying the affected server, and a `retry_status`. In Java and PHP these fields are `mcpServerName` and `retryStatus`; C# uses `McpServerName` and `RetryStatus`, and Go uses `MCPServerName` and `RetryStatus`. Move your handling to the session's events and watch for that error.